**Marking a tool's domain as open or closed**

A memory tool works within a closed domain, whereas a web search tool deals with external entities. The Python Agent SDK records this difference in the `openWorldHint` field of `ToolAnnotations`, passed to `tool()` through `annotations`. Since the field defaults to `True` (external interaction), a closed-domain tool is the case that needs an explicit `False`. The value is advisory, so security decisions in a client should not depend on it.

```python
from claude_agent_sdk import ToolAnnotations

search_hints = ToolAnnotations(openWorldHint=True)
memory_hints = ToolAnnotations(openWorldHint=False)
```